**A validation check that outlives its rule**

Imagine a helper that inspects a conversation before sending it to the Claude API and refuses to continue unless the last assistant turn opens with a thinking block. The check mirrors a real requirement, but one tied to a single mode. For requests with adaptive thinking, that turn is free to begin with a block of any type, so the helper would reject valid conversations. The thinking-first requirement belongs to extended thinking (`thinking.type` of `"enabled"`), the only mode on Claude Haiku 4.5 and Claude Opus 4.5.